**`document_integrity` in Claude for Manufacturing**

`document_integrity` is where the geometry estimate records a check that the Claude for Manufacturing plugin's CAD adapter reference requires around every design or CAM step. A replayed script in Fusion can land geometry from an earlier call, so every body and sketch is listed read-only before and after the step. Any new one the step did not create, by name, is foreign geometry and fails the step. Clean results and "Not checked" are recorded too. Foreign geometry in a fresh document means the add-in is replaying; the user is told to restart Fusion, with no retry until then.